**Connecting Claude to a desktop from the SDK**

To let Claude take screenshots and use the mouse and keyboard through the computer use tool, you need a driver for your desktop. A partner's driver is one starting point. Another is the minimal, non-production Python and TypeScript example in the `computer-toolset` directory of claude-quickstarts, which controls a desktop over VNC. A driver defines a method per tool (`left_click` and `screenshot` are two) and subclasses the beta class `BetaAbstractComputerToolset20260801`, found in `anthropic.tools.computer` in Python.

```python
class MyDesktop(BetaAbstractComputerToolset20260801):
    def __init__(self, display, **options):
        super().__init__(**options)
        self.display = display
```